**Our designer wants a clean chat bubble with no source references. The text comes from Claude's web fetch tool. Can we drop them?**

That depends on what happens between the Claude API and the screen. When the bubble shows the API output directly to end users, include citations to the original source, so the design needs room for them. When your application modifies the output first, for instance by reprocessing it or combining it with material of your own, display citations as appropriate after consulting your legal team.

One practical point: web fetch has citations disabled by default, so set `"citations": {"enabled": true}` in the Messages API tool definition to let Claude cite passages from fetched documents.